A hobbyist who built a Model Context Protocol (MCP) client set a calendar reminder for the day a deprecated capability was due to vanish. The day passed, a new specification revision came out, and the capability is still there. He wonders whether somebody forgot to delete it.

The capability's continued presence is allowed. In the MCP Feature Lifecycle and Deprecation policy, the minimum deprecation window sets only the earliest point at which a feature can be removed. No removal happens automatically when the window ends: Core Maintainers may take the feature out while preparing a release, and a feature may stay Deprecated indefinitely. He should not read its survival as a return to Active, because restoration needs a Specification Enhancement Proposal (SEP). New implementations should still avoid the feature, and with the window over, it can be removed in a later release.